**Q: What has Morgan Stanley's CFO said about working with Anthropic?**

Sharon Yeshaya, Chief Financial Officer of Morgan Stanley, was quoted in Anthropic's December 18, 2026 article about the firm's Claude agents. "We're no longer talking about what AI might do. We're seeing it work in production, tackling some of the most time-consuming work in Finance," she said. She added that, together with Anthropic, the firm was putting the expertise of its controllers to work "in an entirely new way—solving problems faster, strengthening our controls, and giving our people more time to focus on judgment and insights that matter most." Controllers are the finance staff who investigate why records don't match at the monthly close. She ended: "And we're just getting started."